`pending`, `accepted` and `expired` describe where an invite to a Claude Enterprise organization stands. Creating the invite through the Admin API sends an invitation email and starts it as `pending`. It turns `accepted` when the recipient accepts, or `expired` after its server-assigned `expires_at` has passed. Withdrawal is possible only in the `pending` state. To alter the email address or role, withdraw the invite and create another.